`limit` and cursor values each come with a rule on the Activity Feed of the Compliance API on Claude Platform. The largest `limit` accepted for a page is 5,000. A cursor, the value carried from one response into the next request, is an opaque string that client code must not parse. Both rules hold for window polling and for cursor-driven incremental reads.